Auto mode in Claude Code received two improvements in version 2.1.337. On gateways, cloud providers and self-hosted runners, when its safety check is refused or may be blocked, Claude or the session's error now says so and says who can fix it. Auto mode also reads a short reply such as "yes" together with Claude's question in more sessions, including Remote Control sessions and Team and Enterprise cloud sessions.